The tool list of Vybit Notifications, the plugin that integrates Claude with the Vybit notification platform, goes beyond tools for endpoints, subscriptions, sounds and logs. It also contains `peeps_list`, `peep_get` and `peep_create`, which are the last three entries, along with `meter_get` and `get_current_time`. The Claude marketplace listing gives these tools by name only, with no individual descriptions.